**Explaining fallback charges to finance**

*Our finance lead wants one paragraph on how a Claude Fable 5.2 call is charged when it gets declined and a second model finishes the job. Prompt caching is involved too. What do I tell her?*

With the Claude API's beta server-side refusal fallbacks (the `fallbacks` parameter), there are two parts to the charge. If `claude-fable-5-2` declines mid-stream, that attempt is billed at normal rates. The rescue, meaning the fallback model's run of the same request, is billed at the fallback model's own rates. Cache repricing is applied automatically.

Add one caveat to your paragraph: the normal-rates rule describes mid-stream declines. A decline that comes before any output is treated separately, under [How refusals are billed](https://platform.claude.com/docs/en/build-with-claude/refusals-and-fallback#how-refusals-are-billed).